The clinical-trial-protocol skill, from Anthropic's anthropics/life-sciences repository, defines study closure on planned completion through eight items. The last participant completes the last visit, all data are collected and entered, all queries are resolved, and the database is locked. Statistical analysis is performed, the final study report is prepared, close-out visits take place at all sites, and study records are archived.